**Q: I've archived federation issuers in the Claude API before and remember live rules getting in the way. Do service accounts behave differently, or should I expect the same thing?**

Expect the same thing. In the Claude API, service account archival follows the same rule as issuer archival: the archive request is rejected with HTTP 400 while a live federation rule, meaning one that has not been archived, stands in the way.

For a service account, the blocking rules are the non-archived federation rules that still target it. Before calling `POST /v1/organizations/service_accounts/{service_account_id}/archive`, archive those rules or change their target to another service account. The ordering you learned with issuers carries over, in that the live rules are dealt with first and the archive call comes afterward.